When a Claude Code user needs a higher effort level than the organization allows on a model, the remedy is to have an organization admin raise the limit. After the admin does so, the user restarts Claude Code. The sign that this situation applies is the message `Your organization limits effort for <model>`, where `<model>` stands for the model that has the cap.